**Q: What do I need to configure in Entra before `entra_scope` will work for the Claude Office add-in? I'd also like to avoid surprises with token versions.**

`entra_scope`, a manifest key in the claude-for-msft-365-install plugin, makes the add-in send an access token. Prepare your app registration in four steps:

1. Use **Expose an API** with the Application ID URI `api://<guid>`.
2. Add a scope such as `access_as_user`.
3. Grant the same app delegated permission to that scope.
4. Grant admin consent for the tenant.

For the token version, set `accessTokenAcceptedVersion: 2` in the app manifest. Issued tokens then use v2.0 claims: `iss = login.microsoftonline.com/<tid>/v2.0`, `azp` and `preferred_username`. If it stays unset, you get v1.0 tokens, which your validator may reject.